# Briefing: Values That Persist and Values That Change on a Bedrock Agent

**Subject:** the `anthropic_beta_bedrock_agent` resource in the Anthropic Terraform provider (public beta), which manages a Managed Agents agent on Amazon Bedrock.

**Memory tool availability.** The Boolean `tools.memory_toolset_20261030.default_config.enabled` determines whether the agent's memory tools, such as `memory_read` and `memory_write`, are enabled and available to Claude by default. Three situations need to be kept apart:

- If the attribute is not specified, its default is true.
- If the attribute is taken out of the configuration, the current value stays.
- If the list entry is edited or moved, the value can be reset.

Suppose a team applies `enabled = false` and later deletes that line. The value remains false after the deletion, but a later edit or move of the toolset's entry can reset it.

**IAM user identity.** Under the read-only `created_by` attribute, `iam_user_actor` describes an IAM user with two strings. The field `arn` records the user's ARN as it was at the time of the request, and `iam_user_id` records the user's unique ID. A rename affects them differently: the user's ARN changes and its ID does not.

**Agent identity at import.** Terraform adopts an existing agent by its agent ID, which is passed to `terraform import` after the resource address:

```shell
terraform import anthropic_beta_bedrock_agent.example_beta_bedrock_agent '<agent_id>'
```

Here `example_beta_bedrock_agent` is the label of the resource block in the configuration, and `<agent_id>` is a placeholder for the ID of the agent on Amazon Bedrock.